Greta, a student intern at a design agency, is writing a script that prints an identifier for every nested entry in the Terraform data for the agency's Slack workspace. For two of the six kinds she finds no field to print, and she assumes that she has made a mistake.

Nothing is missing from her script. In the Anthropic Terraform provider, a public beta, the `anthropic_beta_claude_tag_slack_workspace` resource lists no nested attributes for the `default` and `slack_default` sources under `sources.instructions` and `sources.model`:

```text
sources.instructions.default
sources.instructions.slack_default
sources.model.default
sources.model.slack_default
```

The other four kinds do carry identifiers. `slack_channel` and `slack_parent_channel` each have `slack_channel_id`, `slack_workspace` has `slack_workspace_id`, and `slack_grid_channel` has `slack`, which holds `channel_id` and `workspace_id`. Greta's script should look for an identifier in those four and skip the lookup for the two defaults.